**Adding capabilities once the Linear bridge is running**

A working base comes before any added capability in the Linear × Claude Managed Agents quickstart. At that point Claude is to let the user choose among custom tools, a memory store, multiagent, outcomes, MCP tools and a mounted GitHub repository, and the user may choose none. Session-side edits belong in `src/agent.ts`, while edits to the agent itself belong in `agents/linear-assistant.md`. These instructions, including their order, come from the quickstart's CLAUDE.md project file in `managed-agents/linear`.